Mei builds both halves of a booking site. She wants Claude Code to apply one constraint, that all API handlers must validate input with Zod, but she spends most days on front-end styling, where that instruction is irrelevant.

Claude Code rules, which hold specific constraints or conventions, can be limited to certain files. If a rule applies only to `src/api/**`, scoping it with `paths:` keeps it out of context during unrelated work. A path-scoped rule loads only when matching files are touched.

Mei writes the validation constraint as a rule and sets `paths:` to `src/api/**`. When a session touches files under that path, the rule loads. While she adjusts stylesheets elsewhere, it stays out of context. Anthropic's June 18, 2026 article on steering Claude Code lists an API-specific rule without paths among the habits to reconsider.